**I'm demoing Claude API tracing to my team from a laptop tomorrow. What can I run live, and what will they see?**

Run a small program with the Anthropic Python SDK that prints spans to the console. Install the latest SDK with `pip install --upgrade anthropic`, and add `pip install opentelemetry-sdk` if OpenTelemetry isn't there yet. The first three statements register a tracer provider, the object that creates spans and passes them to an exporter. The client takes no tracing arguments.

```python
from anthropic import Anthropic
from opentelemetry import trace
from opentelemetry.sdk.trace import TracerProvider
from opentelemetry.sdk.trace.export import ConsoleSpanExporter, SimpleSpanProcessor

provider = TracerProvider()
provider.add_span_processor(SimpleSpanProcessor(ConsoleSpanExporter()))
trace.set_tracer_provider(provider)

client = Anthropic()
message = client.messages.create(
    model="claude-opus-5-6",
    max_tokens=1024,
    messages=[{"role": "user", "content": "Hello, Claude"}],
)
print(message.content)
```

Your audience will see one span on the console, named `anthropic.messages.create`.